At an architecture firm on a Claude Enterprise plan, the office manager, Tobias, has been asked to stop Anthropic's tips and offers from reaching staff. He doesn't know whether to send the request to the firm's founder or to the IT lead, who holds a custom role.

The relevant switch is **Email updates from Anthropic**, which turns those emails on or off for an organization's members. Owners and Primary Owners of Enterprise plans can change it. Members with a custom role that includes Owner access can change it too, so the IT lead qualifies if that role includes Owner access, and the founder qualifies if she is an Owner or the Primary Owner.

If the founder is an Owner and can't find the switch under **Anthropic support and updates** (or **Anthropic updates**), she should contact Support, because the setting isn't available for every Enterprise organization.